# Reviewer's Checklist for an S&P Global IB/M&A Tear Sheet

S&P Global states that outputs from its plugin in the GitHub repository anthropics/financial-services are not guaranteed to be correct and should always be verified. These checks compare a draft Investment Banking / M&A profile with the instructions that the plugin's tear-sheet skill gives Claude.

1. **The Business Overview reads like a pitchbook.** It runs 4-6 sentences in a confident, specific tone and is not the company description pasted from CIQ (S&P Capital IQ). It says whether revenue is recurring or transactional, subscription or license. It also names the customer base at scale, identifies moats by name and frames growth vectors relevant to a buyer or seller.
2. **The Financial Summary has the right columns.** Three actual fiscal years serve as headers. If last-twelve-months (LTM) data exists, a further column sits to the right of the latest year, labeled like "LTM Q3 2025". The skill notes that bankers cross-check valuation on LTM and that fiscal-year figures alone can be 6+ months stale.
3. **All eleven rows are present.** They are revenue, revenue growth %, gross profit, gross margin %, EBITDA, EBITDA margin %, operating income, net income, capex, free cash flow (FCF) and FCF margin %. The skill holds that a buyer evaluates efficiency and cash generation potential, so margins and FCF conversion matter as much as absolute scale.
4. **Capital Structure appears below the summary.** This compact sub-table draws on balance sheet data already retrieved and gives total debt, cash and equivalents, net debt, net debt / EBITDA and the S&P credit rating. An unavailable rating means the row is omitted. The skill describes the sub-table as standard because these figures tell a buyer what the financing picture looks like.